**Q: Hi! I'm building a little tool that manages playlists in Zoom's video library. What calls do I need to list, create, edit and remove them?**

Four operations across two paths cover this in the Zoom Video Management API, as listed by the Zoom plugin for Claude in Anthropic's knowledge-work-plugins repository. The collection path `/video_management/playlists` lists playlists with GET and creates one with POST. The path with a playlist ID updates a playlist with PATCH and deletes it with DELETE.

```
GET    /video_management/playlists                 ListPlaylists
POST   /video_management/playlists                 createPlaylist
PATCH  /video_management/playlists/{playlistId}    UpdatePlaylist
DELETE /video_management/playlists/{playlistId}    DeletePlaylist
```

The right-hand column holds the operation IDs. The plugin's inventory shows only PATCH and DELETE on `/video_management/playlists/{playlistId}`, with no GET on that path.